A car-wash franchise's provisioning script creates an agent, then digs its ID out of the JSON with a fragile chain of `grep` and `sed`. Two flags of the `ant` CLI for the Claude API replace that chain. `--transform` takes a GJSON path that selects a field from the response. `-r` (long form `--raw-output`) prints a string result without quotes, the way `jq` does. Together they yield a scalar that a shell variable can hold:

```sh
AGENT_ID=$(ant beta:agents create --name "My Agent" --model '{id: claude-sonnet-5-6}' \
  --transform id -r)
ant beta:agents retrieve --agent-id "$AGENT_ID"
```

Here `--transform id` picks the new agent's `id`, and `-r` leaves off the quotation marks, so the value drops straight into the next command. The unquoting applies when the transformed result is a string. Agents are a beta resource, which is why both commands start with `beta:`.